Two questions settle how a PDF reaches Claude through the Messages API. First, which kinds of source does the platform allow? That narrows the field. Second, among the kinds that remain, which fits where the file is, how large it is, and how often it will be sent? The candidates are a URL, base64-encoded data, and a Files API `file_id`. Whichever wins goes into the same container, the `document` content block, shown here in Python with base64 data held in a variable `pdf_data`:

```python
{
    "type": "document",
    "source": {
        "type": "base64",
        "media_type": "application/pdf",
        "data": pdf_data,
    },
}
```